**Reading a Managed Agents session's events in TypeScript**

A Claude Managed Agents session reports what it does as a sequence of events, delivered over server-sent events (SSE). In the TypeScript SDK, `@anthropic-ai/sdk`, the feature sits under the `client.beta` namespace. Calling `client.beta.sessions.events.stream(session.id)` returns a stream that you walk with `for await`, branching on each event's `type`.

Order matters at the start of a turn. A stream carries only the events that happen after it has been opened, so you open it first and send the `user.message` second. This is called the stream-first pattern.

```typescript
const stream = await client.beta.sessions.events.stream(session.id);
await client.beta.sessions.events.send(session.id, {
  events: [{ type: "user.message", content: [{ type: "text", text: "Review the auth module" }] }],
});

loop: for await (const event of stream) {
  switch (event.type) {
    case "agent.message":
      for (const block of event.content) {
        if (block.type === "text") process.stdout.write(block.text);
      }
      break;
    case "session.status_idle":
      if (event.stop_reason.type !== "requires_action") break loop;
      break;
    case "session.status_terminated":
      break loop;
  }
}
```

What the agent writes comes in `agent.message` events. Their `content` is a list of blocks, and the words are in `block.text` on the blocks whose type is `"text"`.

Two status events can finish the loop. `session.status_terminated` always does. `session.status_idle` does so only when its stop reason is something other than `requires_action`, since that reason means the session is waiting for the client to respond, and the client has to keep streaming. This minimal loop doesn't answer paused tool calls, so a complete client adds branches for them. The `loop:` label lets `break loop` leave the `for await` from inside the `switch`, where a plain `break` would leave only the `switch`.